Legacy ZDR and `baa_confirmation_required` are the two triggers for creating a new linked workspace (a workspace tied to one customer's user profile) instead of enabling Enterprise Frontier Safeguards (EFS) in the existing one. With Legacy zero data retention (Legacy ZDR), EFS can't be turned on at all, so the platform creates a new linked workspace and moves the customer's traffic over. With `baa_confirmation_required`, which the Admin API bucket-attach request can return, the platform creates the new linked workspace in the Claude Console.